**Q: When launch-your-agent runs my evals, does each one go through an ordinary session, same as an on-demand run?**

It does. As the launch-your-agent skill maps Claude Managed Agents, a session is used for on-demand runs and also for every eval run. Two separate calls create the environment and the session:

```
POST /v1/environments
POST /v1/sessions
```

The first creates the environment, which holds the packages and networking settings and which the skill describes in `environment.json`. The second creates the session. The skill records the session steps in `LAUNCH.md` and keeps the IDs in `IDS.env`. On the skill's overview page, the environment has its own card, while the session appears as the header status.